**Will the old company-wide cap survive a pause?**

Beatriz is the operations manager at a marketing agency. She switched off extra usage for the agency's Claude organization during a slow month and wonders whether she will have to re-enter the company-wide cap later.

She won't. In the Claude API's beta organization endpoints, a spend limit object has a read-only boolean, `is_enabled`. On the `organization` limit, it is `false` when extra usage is switched off for that organization. The `amount` is kept during that time and applies again when extra usage is switched back on. For all other limits, such as a member's per-user limit, `is_enabled` is always `true`, so it says nothing there about whether extra usage is on. Because the field is read-only, Beatriz can read it but cannot set it on the limit.